`ListAllVideos` is an operation in the Zoom Video Management API with the summary "List all videos". It is a GET request, and its path contains no channel or playlist identifier. The Video Management reference in the Zoom plugin for Claude includes it as one of the seven operations under the Videos tag.

```
GET /video_management/videos   ListAllVideos
```